"The Three Pillars of Scientific Work" is the core framework of the Intuition Pumps reference in the scientific-problem-selection skill of Anthropic's Bio-Research plugin. It says that research advances generally fall into one of three categories: Perturbation, Measurement, and Theory/Computation. Each pillar has two dimensions, Logic and Technology. The reference states that understanding which of these areas resonates with a scientist can help identify that person's niche and guide ideation.